**Response fields of Get project document metadata**

`GET /v1/compliance/apps/projects/documents/{document_id}/metadata`, a Claude API compliance endpoint, responds with eight fields: `id`, `claude_project_id`, `created_at`, `filename`, `md5`, `mime_type`, `size_bytes` and `user`. None of them holds the project document's text. A 200 response has this shape, shown with placeholder values:

```json
{
  "id": "id",
  "claude_project_id": "claude_project_id",
  "created_at": "2019-12-27T18:11:19.117Z",
  "filename": "filename",
  "md5": "md5",
  "mime_type": "text/plain",
  "size_bytes": 0,
  "user": {
    "id": "user_01WxYzAbCdEfGhJkMnPqRsTu",
    "email_address": "jane.doe@example.com"
  }
}
```